"Our system prompt is a constant, so we're safe," says the lead of a game-modding helper built on Claude Fable 5.1. The first user message, however, is assembled by a function that runs on every request and inserts the project folder and a turn number.

Preserved thinking on Claude Fable 5.1 covers more than `system`. The Claude API checks each replayed `thinking` block against every message before it, and the opening message precedes them all. An audit must look in both `system` and the first user message for values computed per request:

- date or time
- working directory
- account or user line
- git status
- memory or instruction files re-read from disk
- feature flags
- model or client version strings
- token or turn counters

When such a value differs on a later request, the reasoning after it is dropped or the request fails.